A tea importer's developer wants to hand a colleague only the currency-lookup calls from one run of a pricing agent. His current method is copying fragments from server logs into a text file and guessing which reply belongs to which step.

The Console session viewer for Claude Managed Agents gives a cleaner record. Developers and Admins reach it from the Console sidebar through **Managed Agents** and then **Sessions**. The transcript is grouped by model request, covering thinking, tool calls with their inputs and results, and streaming text, so each lookup sits with its result.

The viewer offers copy and download-as-JSON. When a filter is active, the export is filtered too. He types the tool name into the **Filter events** box and downloads just the matches. For a complete record of the run, he clears the filter first.